**Support reply: "One of our three environments rejects `eager_input_streaming`"**

Thank you for listing your setups: production on Vertex AI, a legacy service running Claude Sonnet 4.5 on an older Amazon Bedrock deployment, and a staging client that reaches Claude through a company gateway.

Some background first. `eager_input_streaming: true` is a field on a tool definition. Normally the Claude API buffers and validates each tool-input parameter before streaming it; the field switches that buffering off for the tool, so fragments arrive as Claude generates them. It is available for all models on the Claude API, Claude Platform on AWS, Claude Models on Google Cloud (Anthropic managed), Amazon Bedrock, Vertex AI and Microsoft Foundry.

**Production on Vertex AI.** This is a supported platform, so you can keep the field.

**The legacy Bedrock service.** Your 400 matches a known exception. Although Bedrock is on the supported list, older deployments of Opus 4.5 and 4.6, Sonnet 4.0 and 4.5, and Haiku 4.5 have rejected the field. Delete it from the tool definitions for that deployment.

**Staging.** It has not failed for you, but a proxy or gateway in front of the API may refuse the field too. Because this client sets a custom `base_url`, we recommend leaving the field off until you confirm that the upstream is the real Claude API.

Where you keep eager streaming, remember its cost: unbuffered input can be cut off or be invalid JSON. Validate the parsed input against the tool's schema, and run the tool only when `stop_reason` is `tool_use`.